An analyst at a regional bank is asked how visible the bank's name is when people put questions to different AI assistants. Her director will challenge whatever she presents, so she needs a starting measurement she can justify. The AI Visibility - Automations.app plugin, listed in the Claude marketplace, includes a skill for this, `ai-visibility-baseline`. According to the listing, it defines a defensible cross-assistant brand visibility baseline from sampled prompts and captured responses. A baseline is the reference point for later comparison, and cross-assistant means that it spans more than one AI assistant. The two inputs are a sample of prompts and the responses captured for them. The listing also calls the plugin instruction-only, with no built-in network client or live integration, so she should not count on the plugin to gather those responses.